Taking a design onward to a shipped product is what four companies say their integrations are for. According to Vercel, a polished, on-brand interface can go straight to Vercel for shipping. Wix describes a connection to Wix Headless that opens its backend infrastructure to designers. In Lovable's account, sketched ideas become production-ready applications inside Lovable, and Replit says an MCP integration lets builders build, refine, and ship their on-brand app designs in Replit. In all four cases the design starts in Anthropic's Claude Design.